Maren builds a writing assistant whose slash menu lists the prompts that a Model Context Protocol (MCP) server offers. Editors add prompts during the day, so her client refetches the list on a timer, and the menu still goes stale between fetches.

The MCP 2026-07-28 specification has a message for this case. `notifications/prompts/list_changed` (type `PromptListChangedNotification`) goes from server to client and says that the server's list of prompts has changed. It arrives only on a `subscriptions/listen` stream, and only when the client asked for it through the `promptsListChanged` filter field. Maren sets that field when she subscribes and refreshes the menu when this arrives:

```json
{
  "jsonrpc": "2.0",
  "method": "notifications/prompts/list_changed",
  "params": {
    "_meta": {
      "io.modelcontextprotocol/subscriptionId": "listen-1"
    }
  }
}
```

The notification is optional. A server that has no prompts leaves `promptsListChanged` out of the types it agrees to honor in its acknowledgment.